**Runbook entry for Ruby 401s on a CLI sign-in: what order?**

*I'm documenting fixes for our team. We use the `anthropic` gem with `ant auth login`. Give me the sequence, cheapest step first.*

Through at least gem version 2.22.0, the Ruby client never renews an `ant` sign-in, so Claude API calls return 401 after the `expires` time shown by `ant auth status`. Work through these steps in order:

1. Run `ant models list`, which renews the existing sign-in.
2. If that command fails, sign in again with `ant auth login`.
3. If the 401 continues, check whether `ant` and the gem read different folders, looking at `XDG_CONFIG_HOME`.

Leave "switch to an API key" out of the runbook, since the sign-in is still good. Add a note that inside Claude Code the user types these commands with a leading `!`.